Feature support for async tools in Claude Managed Agents (beta, header `managed-agents-2026-04-01`) spans permission policies, session budgets, subagents and advisors, workflow runs, defined outcomes, MCP servers, self-hosted sandboxes, session webhooks, web fetch, scheduled deployments and OpenTelemetry spans. Supported does not mean unchanged, because feature-specific rules apply, such as the rules at a budget's cap or the time limits for MCP calls. Two of them deserve early attention. A self-hosted sandbox needs its worker updated first, and with session webhooks a call might get no webhook.